# Why a Claude Code hook sometimes doesn't run

A tool call in Claude Code can go ahead without a configured hook script ever starting, because two filters stand between the event and the script. After an event such as `PreToolUse` fires ahead of a tool call, the matcher has to fit the tool name, and then the handler's `if` condition, when one is present, has to fit the call. Failing either check means the hook is skipped and the call continues. Passing both lets the handler run, after which Claude Code acts on what it returned. Event, matcher, `if`, handler and action are the five stages of hook resolution.